**Q: Zoom Team Chat reporting endpoints: what exists, and where?**

Two operations exist under the Reports tag of the Zoom Team Chat API, and both use `GET`. They sit under the `/report/chat` path, as listed in the Team Chat reference of the partner-built Zoom plugin for Claude:

```
GET /report/chat/sessions
GET /report/chat/sessions/{sessionId}
```

Without a session ID, the call gets chat sessions reports, and its operation ID is `reportChatSessions`. With `{sessionId}` appended, the call gets chat message reports, and its operation ID is `reportChatMessages`. Both paths begin with `/report` rather than `/chat`, and both are relative to the base URL `https://api.zoom.us/v2`.